To keep a Claude Compliance API integration running while its credential changes, leave the existing key alive until the replacement has proven itself. Make a second Compliance Access Key or Console Admin API key with matching scopes, switch the integration over, and confirm that its calls succeed. Only then remove the original. Any paging position saved under the earlier key is still usable afterward, because pagination cursors are tied to the organization rather than to whichever key fetched them. This create, update, verify, delete sequence is the key rotation procedure.